Keeping up with new Claude releases meant quickly updating AI workflows each time a model came to market, Claude 3.5 Sonnet among them. Anthropic's customer story credited this practice to Perplexity, the conversational answer engine founded in 2022. By Anthropic's account, Claude models were available to Perplexity users for powering searches from the time the service launched, and the company moved fast to bring in the latest ones.